Permissions for Claude in Microsoft Foundry come from Azure role-based access control (RBAC) roles, with **Foundry User** and **Cognitive Services User** as examples of appropriate ones. An Azure account without such a role may be missing what it needs to call Claude. Assigning a suitable role is therefore the remedy for the error that this gap can cause, `403 Forbidden`.